**End goal of the Frontier Deployed Engineer Residency?**

Anthropic states the goal as "agentic systems that change how a business runs." The range it has in mind goes from faster, redesigned processes to new products and services. The Frontier Deployed Engineer Residency is the first program of Claude Frontier Academy, Anthropic's nomination-only training for hands-on Claude skills, and its structure points toward that business outcome. Residents first build a Claude system for a simulated enterprise, and those who continue spend 12 weeks leading a Claude deployment at their own organization.